Priya leads a small team that builds booking software. She wants Claude Code to follow house coding rules, review pull requests well, lint files after saving, handle some work separately, and use external tools. Her first instinct is to build one mechanism for all of it.

Claude Code offers five customization options, and they solve different problems. CLAUDE.md is a file of instructions that loads into every conversation. Skills hold task-specific expertise that loads on demand. Subagents carry out delegated work in an isolated context. Hooks are automated operations that fire on events. MCP servers provide external tools and integrations.

Picking the wrong option can lead to unnecessary complexity or to building the wrong thing. Priya should therefore match each need separately: coding rules to CLAUDE.md, the review procedure to a skill, linting to a hook, separate work to a subagent, and external tools to an MCP server.